A platform engineer was asked two questions by her director: how would staff get access to a model, and how would the team decide when to switch to a newer one? She looked at how the trading firm Optiver handles both, as described in Anthropic's case study on Optiver's use of Claude Code. For access, Optiver engineers reach Claude through Optiver's model gateway, which sits inside infrastructure the firm already governs. For upgrades, every new model runs against a fixed evaluation suite, and that run happens before work moves to the model. At Optiver, then, a newly released model is tested against the same set of evaluations first and takes on engineering work afterwards.